**The `To turn thinking off on this model` message**

Claude Sonnet 5.5 returns this text when a Claude API request contains `thinking: {"type": "disabled"}`, a value the model rejects:

```text
To turn thinking off on this model, send "thinking": {"type": "between_tools"} instead of {"type": "disabled"}. The model does not think before responding. The short updates it writes between tool calls come back as thinking blocks.
```

The message names the replacement. `between_tools` switches off up-front thinking, which is the thinking the model would do before it responds. The request's effort level, set in `output_config.effort`, must be `high` or below when `between_tools` is sent.